Every Friday, an operations manager at a city water utility writes down the funds remaining for Claude for government and subtracts the figure from last week's to estimate what her team spent. This week the drop is far larger than her small team's activity would explain.

The subtraction misleads her because the number isn't hers alone. The balance on the **Billing** page belongs to the billing account, a funding pool that pays for one or more organizations in the tenant, and it is shared by every organization the account funds. Her utility manages an account that also funds other organizations, so their usage on self-managed seat tiers lowers the same balance. For her own organization's usage, the place to look is the **Analytics** page, which can replace the Friday arithmetic.